**Local stdio MCP server, client always connected. Which Events delivery mode?**

Push is the fit for that setup. In the Model Context Protocol's Events extension (Beta), push delivery uses the `events/stream` method: the client opens a long-lived request and holds it open, and the server sends events over it as notifications. It is meant for local (stdio) servers and for clients that stay connected, which describes your case on both counts. The event type has to list push among its delivery modes for a client to subscribe this way. For a client that can't keep a request open, the other two modes are poll (`events/poll`) and webhook (`events/subscribe`).